A technical writer preparing an onboarding guide wants to tell new teammates where to look in the written summary of an automated coding run: where it starts, how the steps are divided, and where the outcome sits.

The anthropics/claude-code-action repository shows the layout in its test fixture `test/fixtures/sample-turns-expected-output.md`, whose values are sample data. The report opens with a "## Claude Code Report" heading, followed by a "🚀 System Initialization" section that states how many tools were loaded. Each turn comes next, separated by horizontal rules (`---`). A "✅ Final Result" section closes the report with a summary and a line giving cost and duration. The fixture begins and ends like this, with the turns omitted:

```markdown
## Claude Code Report

## 🚀 System Initialization

**Available Tools:** 8 tools loaded

---

## ✅ Final Result

Successfully removed debug print statement from file and added review comment to document the change.

**Cost:** $0.0347 | **Duration:** 18.8s
```